**`thinking_delta` as the signal for a streamed progress update**

`thinking_delta` events carry the text of a streamed progress update, the note that Claude API models such as Claude Opus 5.5 write before a tool call (beta). The order is `content_block_start`, `thinking_delta` events, a `signature_delta`, then `content_block_stop`, all ahead of the tool call's `content_block_start`. The block opens with empty `thinking` and `signature`, so under `display: "updates"` a client classifies it once a delta has text:

```sse
event: content_block_delta
data: {"type":"content_block_delta","index":1,"delta":{"type":"thinking_delta","thinking":"Tokens in auth.py last an hour. Checking whether session.py refreshes them."}}
```

Several seconds of waiting before an update is normal.